About $15 is the worst month for a nightly run of the Claude Cookbook scheduled repository reviewer at its default settings: 30 follow-up runs at a $0.50 ceiling, with the occasional cold rebuild (a new baseline review from an empty session) on top. Recorded runs landed far lower, at a few cents apiece, since the cap exists to stop a runaway agent. The ceiling repeated each night is `FOLLOW_UP_BUDGET_USD`. The baseline review has a separate one, `FIRST_RUN_BUDGET_USD`. Both belong to the Claude Agent SDK Python script `scheduled_review.py`, which divides its turn caps along the same line.